**Do and don't: sizing and scoping a Claude task budget**

These guidelines concern task budgets, which give a supported model such as `claude-sonnet-5-5` an advisory token allowance for an agentic loop and show it a running countdown.

**Do** apply a budget to agentic workflows in which Claude makes multiple tool calls and decisions before finalizing its output and waiting for the next human response. Good reasons are self-regulated token spend on long-horizon tasks, a predictable per-task cost or latency ceiling that you need to enforce, and a graceful finish as the budget nears its end.

**Do** plan per turn. A budget covers one agentic turn, another name for the loop: everything Claude does in response to a single user message without tool results, however many requests that takes.

**Don't** treat the figure as an allowance for a whole conversation. Any later user message with no tool results begins a new turn with a fresh budget. A typical example follows a turn that ended because the budget ran out:

```json
{ "role": "user", "content": "Continue." }
```

**Don't** assume the fresh budget ignores the past. Today the countdown still counts earlier turns' history while that history is in the context.

**Do** set the budget generously and let the model pace itself.

**Don't** try to reproduce the countdown in your client. It reflects tokens Claude has processed in the current loop. Tokens you resend between requests are not what it measures, so a client that sends full history each time might arrive at a different count.

**Do** record the feature as beta wherever you deploy. That status holds on Microsoft Foundry, on Claude Models on Google Cloud (both Anthropic managed and Google managed), on Claude Platform on AWS and on the Claude API.